**Quick version please: Claude-made plugin to directory listing, what are the steps?**

Three steps take a plugin made with **Create with Claude** in claude.ai or the Claude desktop app to a submission for Anthropic's directory:

1. **Get the plugin as a folder.** Ask for it in the conversation where Claude built it, download the zip, and confirm that the expected files are inside.
2. **Check the manifest and README.** The manifest is the `plugin.json` file. Unzip the folder and review it, since Claude leaves placeholders such as your name and may add fields the manifest doesn't use.
3. **Push and submit.** Put the folder in a public GitHub repository and follow the standard plugin submission process.